A patient placed in hospital observation with no emergency department (ED) visit beforehand gets the direct-referral code in addition to the per-hour observation service. That hourly HCPCS Level II service applies whenever documentation shows the patient entered or stayed in observation status. Claude receives this guidance from the `procedure-coding` skill, which Anthropic keeps in its anthropics/healthcare GitHub repository.